**Who can actually see the CA private key once I supply it to an MCP tunnel install?**

On Kubernetes, anyone who can read the Secrets in the tunnel's namespace can read it. On Docker Compose, the same goes for anyone who can read the `data/` directory. Supplying your own certificate authority (CA) and key to a Claude Enterprise MCP tunnel puts that key in the deployment itself.

That exposure is the reason your company CA must stay out of the deployment. When you replace the CA you supplied, generate a separate one that serves this tunnel only, working in a new, empty directory, and deploy that CA's `ca.crt` and `ca.key`.